The vocabulary panel on a language tutor's home screen said "Usage limit reached," so she added credits to her Claude account. Ten minutes later the message is still there, and she suspects the widget is broken. It is a custom widget in Claude for Android, in beta on the Pro, Max, and Ultra plans, and the delay is expected.

A widget that asks Claude shows "Usage limit reached" when the user is past the plan's limit without usage credits. The notice can stay for 30 minutes or more after credits are added, so she can simply wait. It is a different message from "Daily limit reached," which appears once a widget has asked Claude 30 times in a day on one device.